**Q: We host our plugin `marketplace.json` on the same gateway that Claude Desktop uses for inference. Do I need to issue a separate credential for it?**

No. Claude Desktop v1.32352.0 (2026-08-17) added `inferenceCredential` as a `credentialKind` for `allowedPluginMarketplaces`, a beta setting in third-party (3P) deployments. A `url` marketplace (a hosted `marketplace.json` serving plugins as zip archives over HTTPS) that lives on your inference gateway was then fetched with the same credential the app already used for inference. The value to set for that marketplace is:

```
credentialKind: "inferenceCredential"
```

A later release, v1.37937.0 (2026-08-25), also allowed this value for a `url` marketplace on the bootstrap server's own origin, fetched with the sign-in used for the bootstrap configuration.